**Q: Four of us are working on something that only concerns our small group. Should each of us message Claude separately, or should we put it in the big team channel?**

Neither one. In Claude Tag, work that is only for a specific group belongs in that group's private channel, so ask Claude there. It is the same call you would make with a human teammate: you would raise the group's work where the group talks.

Separate direct messages would leave each answer with the one person who asked. The public channel is meant for work that anyone on the team could use. Check that the work really is only the group's, though. If it fits both the private channel and a public one, choose the public channel.